The Aiwyn Tax plugin, listed in the Claude marketplace, takes tax documents as input and returns a PDF. A user gives Claude their tax documents, with W-2s as the listing's example, and receives a 1040 PDF in return. The listing states the workflow in one line: "Give Claude your tax documents (e.g. W-2s) and get a 1040 PDF back."